# Decision Guide: Making a Claude Code Plugin Configurable

The plugin-settings skill in Anthropic's plugin-dev toolkit covers configuration stored in `.claude/plugin-name.local.md`, a file with YAML frontmatter between `---` lines and a markdown body. The questions below match a goal to the technique that the skill shows.

**Is this the right skill?** By its description, it fits a user who wants plugin behavior to be configurable. It also fits questions about "plugin settings", "per-project plugin settings", ".local.md files", "plugin state files", "store plugin configuration", "user-configurable plugin" or "read YAML frontmatter".

**Should a hook be switchable on and off?** Use the "Temporarily Active Hooks" pattern. The script exits early if the settings file does not exist or if `enabled` is not `true`. This avoids editing `hooks.json`, which requires a restart.

**Should a command change how it processes data?** List the settings lookup among its steps, as the skill's example does:

```markdown
---
description: Process data with plugin
allowed-tools: ["Read", "Bash"]
---

# Process Command

Steps:
1. Check if settings exist at `.claude/my-plugin.local.md`
2. Read configuration using Read tool
3. Parse YAML frontmatter to extract settings
4. Apply settings to processing logic
5. Execute with configured behavior
```

**Should an agent adapt to the project?** Refer to the settings in the agent's instructions:

```markdown
---
name: configured-agent
description: Agent that adapts to project settings
---

Check for plugin settings at `.claude/my-plugin.local.md`.
If present, parse YAML frontmatter and adapt behavior according to:
- enabled: Whether plugin is active
- mode: Processing mode (strict, standard, lenient)
- Additional configuration fields
```

The agent's parsing step is conditional, since it applies only when the file is present.